For an in-house to-do service, Rafael plans custom MCP methods and wants to name them with a `tasks/` prefix, since the word describes his data well. A colleague suspects that the names are already taken.

The colleague is right. SEP-2663, the Final-status proposal created 2026-04-27 for the MCP Tasks Extension (asynchronous task handles that clients poll), reserves these identifiers for that extension:

- the `tasks/` method prefix
- the `notifications/tasks/` notification prefix
- the value `"task"` for `resultType`, the result discriminator
- the label `io.modelcontextprotocol/tasks`

The extension's own methods, `tasks/get`, `tasks/update` and `tasks/cancel`, sit under the reserved method prefix. Rafael picks a different prefix for his to-do methods and notifications, and he keeps `"task"` out of his own `resultType` values. Since the SEP is a historical record of the accepted design, he checks the current MCP specification as well.